**Persistent, live-updating views inside an email agent**

Suppose an email workflow needs a view whose data is still there in the next session, refreshes as changes arrive over WebSocket, and lets the user launch actions from the UI. The developer may also want edited templates picked up automatically when files change, a JSONL record of every state change, generics-based TypeScript typing, and data kept apart from rendering code. In the anthropics/claude-agent-sdk-demos repository, the email agent demo supplies all of this through its UI State and Components System.